A meeting transcript, a blog post, a doc or a set of notes can become social media posts, written for each channel a user publishes to. A marketer holding a finished blog post, for example, can hand it to Claude and request a post for every channel in the account. Requests of this kind depend on having connected Buffer, the social media scheduling tool whose plugin is listed in the Claude Marketplace.